# Design note: sizing responses from an MCP server used by Claude Code

**Context.** An MCP server offers a schema tool and a log search tool to Claude Code users. Both can produce large results, and the design has to respect the limits that Claude Code enforces.

**Transport ceilings.** Over HTTP or SSE, Claude Code stops reading a response once it passes 16 MiB, and the request fails. The size is measured after decompression and applies to one JSON response body or one event of an event stream, so compressing the payload doesn't avoid the limit. Over WebSocket the consequence is wider: a single message above 16 MiB makes Claude Code close the connection, and the calls in progress on that server fail. The log search tool therefore paginates, keeping each response or message under the limit.

**Declaring a text limit.** The schema tool sets its own threshold in its `tools/list` entry:

```json
{
  "name": "get_schema",
  "description": "Returns the full database schema",
  "_meta": {
    "anthropic/maxResultSizeChars": 200000
  }
}
```

For text content, Claude Code uses this value in place of the user's `MAX_MCP_OUTPUT_TOKENS` environment variable, which covers tools that declare no limit. The annotation gives no exemption to image data, which stays under `MAX_MCP_OUTPUT_TOKENS`.

**Error text.** For a call that completes in the foreground, the text of a result marked `isError: true` reaches Claude as the tool's error message. Beyond about 11,000 characters, only the first 5,000 and the last 5,000 survive, joined by a marker stating how many characters were removed. The server should put the cause of a failure at the start or end of the message.